A company may want to stop people from using its domains to create new Claude or Claude Console organizations, personal accounts among them. Owners can block this for all of the organization's verified domains, although the control only becomes visible after domain verification is complete. It is located on the Organization and access page in Claude, under Security, and is a toggle labeled "Restrict organization creation."